# Attachments under Inference hooks: before, during and after a check

Claude Enterprise organizations use Inference hooks to have their own AI security server allow or deny requests before inference. An attached file meets that server at up to three moments.

## At upload

File checks are in beta, need the **Check files** setting, and cover only some uploads on claude.ai. For a covered file, the server can allow or deny it by its Microsoft Purview sensitivity labels (MIP labels). This works with **Send file content** off, so the whole file does not have to be sent.

## With the prompt

A prompt frame, the data sent for a prompt check, can hold the attachment's metadata and extracted text. Raw file bytes and raw image bytes are never in it. A screenshot of a document is image-only content, so a prompt check does not inspect it. Even for an ordinary document, the transcript might hold only the parts Claude reads as text.

## After a denial

The file often comes back unless the user acts:

| App | What is resent | What the user does |
| --- | --- | --- |
| claude.ai on the web, Claude Desktop | Editing a message resends its attachments | Removes them during the edit, or opens a new chat |
| Cowork | An edit resends attached files, and **Restart from here** resends the whole message unchanged | Selects **New task** when the content is in a file or an earlier message |

In claude.ai, including Claude Desktop and the mobile apps, the edit goes on the denied message or an earlier one, and a corrected copy should not be sent as a new message. In Cowork, editing is the remedy when the denied message is the user's latest.